GitHub's remote MCP (Model Context Protocol) server connects Claude Code to GitHub and authenticates with a personal access token passed as a header. Generate a fine-grained token in your GitHub token settings, with access to the repositories Claude should work with, and put it in place of `YOUR_GITHUB_PAT`:

```bash
claude mcp add --transport http github https://api.githubcopilot.com/mcp/ \
  --header "Authorization: Bearer YOUR_GITHUB_PAT"
```

The command does not validate the token, so confirm the connection in `/mcp`. Claude Code can then take requests such as "Review PR #456 and suggest improvements."